# Troubleshooting: Claude Science under WSL

**Applies to:** the Linux command-line version of the closed Claude Science app (access ended December 16, 2026; January 8, 2027 for Enterprise), running on Windows under WSL 2 with Ubuntu 24.04 or later. WSL 1 doesn't qualify.

The normal start, in the Ubuntu terminal, is:

```bash
claude-science serve --port 8765 --no-browser
```

It prints a link beginning with `http://127.0.0.1:8765`, which you open in a Windows browser.

**`daemon already running`.** Claude Science is already up. Run `claude-science url` to print a fresh link and open it in a Windows browser.

**`port 8765 is already in use`.** Another program, or a second copy of Claude Science, holds the port. Start on a different one, for example `--port 8080`.

**The link stops working.** Run `claude-science status`. If the app is still running, `claude-science url` gives a new link. Claude Science stops whenever WSL shuts down, such as after `wsl --shutdown`, and then needs the start command above again.

**An SSH host can't be added.** Under WSL the app reads Ubuntu's `~/.ssh` and not the Windows settings. Copy the host's entry from `C:\Users\<you>\.ssh\config`, along with its key file, into Ubuntu's `~/.ssh` folder, then run `chmod 600` on them.

**Projects from the Windows app are missing.** The two copies are separate. WSL projects stay in WSL, and the Windows app keeps its own.

**Your work is missing after you moved the data folder to `~/.claude-science`.** The folder went inside `~/.claude-science` and kept its name. Don't move it again. Contact Claude support.